**Building a platform matrix for our Claude agent: task budgets on Vertex AI, Foundry and Bedrock. Yes or no for each?**

Vertex AI and Microsoft Foundry are a yes, in beta. Amazon Bedrock is a no, as task budgets aren't supported there.

Two more rows are worth adding. The first-party Claude API has task budgets in beta, and so does Claude Platform on AWS, the Anthropic-operated offering that's distinct from Bedrock. That makes it the AWS route to pick when the agent depends on this feature.

The beta header for the four supported platforms is:

```
task-budgets-2026-03-13
```